An escape-room designer's agent has written a new puzzle sequence to `/mnt/session/outputs/` in its sandbox, and she wants it on her own disk to print before Saturday's opening.

Files that an agent in Claude Managed Agents (beta) writes to that directory become available through the Files API, scoped to the session. In Python, list them with the session ID and the required beta header, print what is there, and save one:

```python
files = client.beta.files.list(
    scope_id="sesn_abc123",
    betas=["managed-agents-2026-04-01"],
)
for file in files:
    print(file.id, file.filename)

content = client.files.download(files.data[0].id)
content.write_to_file("output.txt")
```

The listing uses `client.beta.files`, while the download uses `client.files`. This code saves the first file in the list, so check the printed filenames when a session has several. If the puzzle file is missing, list again after a short delay.